For sensitive work, or for a codebase you don't know yet, you may want Claude Code to check with you before most file edits, shell commands, and network access. One permission mode does that: on your computer it lets through only reads of files within your working directories and actions like starting a subagent, and it prompts for most of the rest. That mode is Manual mode, written as `default` in configuration.